Read, plan, act, observe: these four steps make up the agentic loop that Claude Code runs when working on a task. A beginner can see the loop applied to a live bug, after the command-line interface has been installed and aimed at a real repo, in the first-task portion of Anthropic's webinar "Claude Code: Foundations".